**Turning approved estate flags into CRM tasks**

When an advisor approves a flag from a household's estate review, that flag can become a tracked follow-up task in the CRM. The step is optional and depends on advisor approval, and it is the sole write made by the skill that produces the review. Drafting trust language, giving legal advice, retitling an account and changing a beneficiary are all ruled out by that skill's own description. It is estate-and-tax-brief, in Anthropic's Claude for Financial Advisors plugin.